The tunnel chart, which deploys the tunnel stack for a Claude Enterprise MCP tunnel to Kubernetes, comes with deployment steps whose outcome is a reference deployment. Those steps include rendering the manifests for review and installing the chart. Following them doesn't tailor the install to your organization. Adapting the deployment to your organization's security requirements is your responsibility.